**Q: Our web app shows Claude's answer in a card with fixed fields, so free-form prose breaks the layout. What does the Messages API offer for that?**

Structured outputs is the feature built for this. You describe the card's fields as a JSON schema and send that schema in the request under `output_config.format`. The `format` value is an object with two parts: `"type": "json_schema"` and a `schema` field that holds the schema itself.

On the way back, look at `stop_reason` first. If it is `end_turn`, take the last `text` block of the response and parse the JSON from there. Any other stop reason means the JSON can be missing or incomplete, so give your card a fallback for that case.